Credentials for the Claude API don't have to appear in PHP source code. With the `ANTHROPIC_API_KEY` environment variable set, or with another credential configured such as an `ant auth login` profile, the Anthropic PHP SDK picks up authentication by itself. The code only imports `Anthropic\Client` and calls the empty constructor:

```php
use Anthropic\Client;

$client = new Client(); // no key argument
```